An architect at an analytics firm keeps job status in one fast service while the heavy report generation runs on separate worker machines. He wants status checks to take about the same time whether a job is running or waiting on a user's answer.

Model Context Protocol (MCP) proposal SEP-2322, Multi Round-Trip Requests (created 2026-02-03, status Final), was shaped with such setups in mind. In its persistent workflow, built on the Tasks API, `tasks/get` reports the status and `tasks/result` delivers the input requests. The authors kept the two apart for implementations that hold task state and the tool implementation on separate infrastructure, so `tasks/get` has a consistent latency profile in any task state.

The price is one extra round-trip to the server. The authors accepted it and noted it could be optimized later if it becomes a problem. The current MCP specification is authoritative over this proposal.